A developer looking for a starter template to fork should go to the anthropics/claude-quickstarts repository on GitHub. That is the direction given by the README of the `demos` directory in anthropics/claude-code-playground, which states that its own demos do not serve as starter templates. The playground, maintained by the Anthropic DevRel team and not an official Anthropic product, keeps its demos for another purpose: displaying an outcome and explaining the prompting behind it.